When getting the answer right outweighs what the request costs, the Claude API effort level to choose is `max`, sent as `output_config: {effort: "max"}`. A developer who instead wants a good compromise between thorough work and economical token use will often find it at `medium`, sent as `output_config: {effort: "medium"}`. Both are values of the same effort parameter.